A startup's staging area in its Anthropic organization is ready, and Hana, the DevOps engineer, wants the deployment pipeline's account let in. She also wants to know which other automation accounts are already there. Her attempt with the method for adding members felt like the wrong tool.

In the Anthropic Python SDK, a workspace has its own resource for service accounts, separate from `members`. `client.organization.workspaces.service_accounts.add(workspace_id, **params)` adds a service account to a workspace with POST /v1/organizations/workspaces/{workspace_id}/service_accounts and returns a `ServiceAccountWorkspaceMember`. The listing comes from `client.organization.workspaces.service_accounts.list(workspace_id, **params)`, a GET on the same path that returns `SyncPageCursor[ServiceAccountWorkspaceMember]`. Both start from the workspace's ID, which is what Hana has in hand.

```python
# client is the SDK client; params holds the request's parameters
added = client.organization.workspaces.service_accounts.add(workspace_id, **params)
present = client.organization.workspaces.service_accounts.list(workspace_id)
```